**I administer a managed MCP server entry in Claude Desktop on 3P. How do I get its Entra sign-in to use the OS account picker?**

Edit the `oauth` object in that server's entry and set `authFlow` to `broker`. This routes the sign-in through the OS identity broker, the operating system's built-in Microsoft sign-in component. The setting isn't enough alone: the same object must also contain `tenantId`, `clientId` and `scope`. With placeholders for your own values, that part of the entry reads:

```json
{
  "oauth": {
    "authFlow": "broker",
    "tenantId": "TENANT_ID",
    "clientId": "APPLICATION_CLIENT_ID",
    "scope": "SCOPE"
  }
}
```

On Linux, or on a Windows or macOS device where the broker is unavailable, a managed MCP server signs in through the system browser instead.